# Runbook: applying several installation settings to one plugin

This runbook covers an organization-owned plugin in a Claude Enterprise organization. It uses the Plugins API through the Python SDK and an Enterprise Admin API key with `write:plugins`. An installation setting controls who can use the plugin, for the whole organization or for one group.

**Before running**

1. Confirm that each value is one of `required`, `auto_install`, `available` or `not_available`. It is sent as `installation_preference`, the only body field of `POST /v1/organizations/plugins/{plugin_id}/installation_settings/{target}`, and it cannot be omitted.
2. Include the `organization` target only if the plugin should stop following its marketplace's default. Sending a value identical to the default still sets `organization_installation_preference_inherited` to `false`.

**Run the writes sequentially**

```python
import anthropic

client = anthropic.Anthropic()

plan = [
    ("organization", "available"),
    ("rbac_group_01F3xQqQzXyWvUtSrQpOnMlK", "auto_install"),
]

for target, preference in plan:
    client.organization.plugins.installation_settings.update(
        target,
        plugin_id="plugin_01Hq3vX8kZcN2mB7pR4tY9wL",
        installation_preference=preference,
    )
```

The target goes first in `update`, followed by the keyword arguments. The plain loop is deliberate: simultaneous writes for one plugin are handled one after another, and some may be turned away.

**If a write gets `503` with `x-should-retry: true`**

This is the response a colliding write can receive in place of being applied. Wait one or two seconds and send the same write again. Rerunning the whole plan is also harmless, because a target that already holds the requested value is left unchanged.

**Returning to the default**

Removing the organization-wide setting puts the plugin back on its marketplace's default without touching group settings.